**Task budget charge next to input size, requests 2 and 3**

A task budget charge is often smaller than the request that triggers it. Task budgets (Claude API beta, `task-budgets-2026-03-13`) give Claude an advisory token allowance and skip history it has already seen. In Anthropic's audit example, request 2 transmits about 7,800 input tokens and 6,800 count against the budget. Request 3 carries the full history plus a second tool result, about 13,000 input tokens, and only 7,200 count.